**Three things in my prompt refresh every turn: a message counter in `system`, an app-state footer, and a pinned document. Same fix for all?**

Same cause, three different remedies. On Claude API models with preserved thinking (Claude Fable 5.2, Opus 5.5+ and others), rewriting already-sent content in place invalidates the `thinking` blocks after it.

- **Counter in the system prompt:** Tier 1, accidental, like a date or live state re-rendered there. Remove the edit.
- **Footer:** tail state re-rendered every turn is Tier 2, fixable. Append it as new turns rather than rewriting it.
- **Pinned document rewritten every turn:** Tier 3, recurring. Measure how much reasoning gets dropped, then decide.

The first two are one-time fixes, while the third keeps costing on every conversation that reaches it.